**Q: What IAM role does Claude Desktop on 3P need on Google Cloud? Our security team prefers custom roles over predefined ones.**

Every authenticated principal needs permission to call the model on Google Cloud's Agent Platform (formerly Vertex AI). The standard choice is the **Vertex AI User** role, `roles/aiplatform.user`, granted on the project's **IAM** page. Who receives it depends on the authentication approach: the service account if you use a service-account key file, or the Google group containing your users if you use in-app Google sign-in. A narrower custom role works too, provided it includes at minimum this permission:

```
aiplatform.endpoints.predict
```